**Dragonboat Plugin for Claude: The Tool Families Compared**

The Dragonboat plugin in the Claude marketplace lists 24 tools, and their names fall into four families by leading verb. Search is the largest family with nine tools, followed by create with six, get with five, and a group of four that link or promote.

| Family | Count | Tools |
|---|---|---|
| Search | 9 | `search_capabilities`, `search_customer_requests`, `search_metadata`, `search_objectives`, `search_portfolio_history`, `search_portfolio_items`, `search_solution_requests`, `search_timeframes`, `search_user_views` |
| Create | 6 | `create_capability`, `create_customer_request`, `create_entity_comment`, `create_objective`, `create_portfolio_item`, `create_solution_request` |
| Get | 5 | `get_custom_fields`, `get_org_integrations`, `get_portfolio_item_integrations`, `get_portfolio_item_pdlc_deliverables`, `get_system_field_names` |
| Link and promote | 4 | `link_portfolio_item_to_integration`, `link_portfolio_item_to_request`, `link_request_to_portfolio_item`, `promote_request_to_portfolio_item` |

Several objects appear in both the create and search families. Capabilities, customer requests, objectives, portfolio items and solution requests each have a create tool and a matching search tool. `create_entity_comment` is the one create tool without a search counterpart, while metadata, portfolio history, timeframes and user views appear only on the search side.

The get family is split between fields and integrations. Two tools name fields (custom fields and system field names), two name integrations (one at the organization level and one per portfolio item), and one names a portfolio item's PDLC (product development lifecycle) deliverables.

Every tool in the link-and-promote family names a portfolio item. Linking between a portfolio item and a request is listed in both directions, a third link tool ties a portfolio item to an integration, and the single promote tool is `promote_request_to_portfolio_item`.